**Q: I figured TRES's `accountTxsSummary` gives one row per address, so the contacts export can just copy the results straight into a sheet. Am I missing something?**

You are. The query can return the same address more than once, for example as different casing variants of one EVM address, or as separate rows for its sender and receiver context.

For that reason the `tres-export-3rd-party-contacts` skill in the TRES Finance plugin deduplicates on the lowercased `accountIdentifier`, building a dictionary keyed by `accountIdentifier.lower()`. For each address it keeps the original casing from the first occurrence and adds up the inflow and outflow transaction counts and fiat values across the repeated rows. Results whose `accountIdentifier` is empty or null are skipped.